A platform engineer at a meal-kit company is drafting one upgrade ticket for every squad, whatever its language. The shared symptom: model lookups that attach a beta flag have to be rewritten.

Under Claude API version `2026-10-21`, the non-beta Models methods stop taking `betas` (`Betas` in C# and Go, `.addBeta()` in Java), and the `ant models` commands stop taking `--beta`. Beta headers are sent by calling the same methods on the beta namespace:

| Language | Namespace |
|---|---|
| Python, TypeScript, Ruby | `client.beta.models` |
| C#, Go | `client.Beta.Models` |
| Java | `client.beta().models()` |
| PHP | `$client->beta->models` |
| CLI | `ant beta:models` |

The ticket should mention types too. In the SDKs, the beta methods return `BetaModelInfo` where the non-beta ones return `ModelInfo`. In Ruby those classes are `Anthropic::Beta::BetaModelInfo` and `Anthropic::ModelInfo`.